An engineer automating dependency updates for a podcast hosting service supplies one GitHub token and expects it to cover both pushing branches and opening pull requests. Managed Agents authenticates those two actions with separate credentials.

The `authorization_token` on the `github_repository` resource is the repository clone token. A git proxy on Anthropic's side injects it into `git pull` and `git push` traffic. It does not authenticate the GitHub MCP server, whose `create_pull_request` tool opens the pull request. That server's OAuth credential is stored in a vault, which the session attaches through `vault_ids`. In Python:

```python
import os

session = client.beta.sessions.create(
    agent=agent.id,
    environment_id=env_id,
    vault_ids=[vault_id],  # GitHub MCP OAuth credential
    resources=[{
        "type": "github_repository",
        "url": "https://github.com/owner/repo",
        "authorization_token": os.environ["GITHUB_TOKEN"],  # clone token
        "checkout": {"type": "branch", "name": "main"},
    }],
)
```

The engineer supplies both credentials, and `agent` must already declare the GitHub MCP server.